# Handover note: taking over encryption key setup for our Claude workspaces

You are inheriting the job of attaching our customer-managed key (CMEK) to new workspaces. That key lives in our own key management service, and Anthropic encrypts our data with it. Here is what the job involves.

**Confirm you can do it.** Attaching a key in the Claude Console takes the Organization Admin role. The organization itself also needs CMEK access, granted through Enterprise Frontier Safeguards (EFS, currently in beta) or Enterprise Data Controls.

**Know which stage you are in.** Creating the key and registering it with Anthropic is stage one. Registration alone doesn't attach the key to anything. Stage two is the attachment, repeated for every workspace that should use the key, and it is permanent.

**Do stage two early.** When a team asks for a workspace, attach the key before they send traffic. A workspace that is already live can wait up to a day for the key to take effect.

**Where to click.** Open the Data retention page at platform.claude.com/data-controls/retention, choose the workspace at the top, select the key under **Encryption key**, and save. Ask about storage first. Anthropic-managed storage needs nothing further, whereas customer-owned storage needs a storage destination connected to the organization under **Storage destinations** before you attach the key.

**If a team is on a cloud-hosted variant.** Those steps don't carry over unchanged:

- On Claude Models on Google Cloud (Anthropic managed), open the Claude Console from the Google Cloud console and follow the own-key steps for adding cloud resources. The role you need there is `roles/claude.admin` rather than Organization Admin, and a bucket is not required.
- Claude Platform on AWS has a CMEK setup procedure of its own.